Total signups ever and total page views keep rising without showing whether a product is healthy. Counts of tickets closed or PRs merged describe how busy a team was, not what happened for users or the business. The first kind of number is called a vanity metric, and a dashboard built on the second kind is called an output dashboard. Both definitions come from the metrics-review skill in Anthropic's product-management plugin, which lists each as a dashboard anti-pattern.